**What does Claude's "fast mode" actually buy me? My coding assistant sends prompts of around 300k tokens and writes long answers.**

It buys generation speed. Fast mode provides up to 2.5x higher output tokens per second, and you pay premium prices for it. On Claude Opus 5.6, for instance, fast mode costs $8 input and $40 output per million tokens, compared with the standard $4 and $20.

Prompt size doesn't change that rate. Fast mode prices apply across the full context window, including requests over 200k input tokens, so a 300k-token prompt pays the same per-token price as a short one.

One restriction matters if you also run bulk jobs: fast mode is not available with the Batch API, the asynchronous option that is discounted by 50 percent.